GitHub does not hand an identity token to a job that has not explicitly requested one. That token is what Workload Identity Federation trades for a short-lived Anthropic access token for the Claude API, so a GitHub Actions workflow needs it to authenticate this way. Put the following block on the individual job or on the whole workflow:

```yaml
permissions:
  id-token: write
  contents: read
```

The required entry for the identity token is `id-token: write`.